**Q: Total beginner here. What is a "Skill" in Claude? Is it just a saved prompt?**

A saved prompt would be only one piece of it. A Claude Skill is an organized package with three kinds of content: instructions, executable code and resources. Together they give Claude a specialized capability for a specific task, such as producing an Excel workbook or a PDF.

A good mental model is an "expertise package." Claude can discover a Skill and load it dynamically, which means the package's full contents come in when the Skill is relevant to the task rather than sitting in the prompt from the start. Because a Skill can carry working code and supporting resources next to its written guidance, it does more than text instructions alone.